**Which version pointer moves at each step of a release?**

*Experienced with deploy tooling, new to Claude Enterprise plugins. Sketch upload, test, promote and revert for me in terms of the two ID fields.*

Assume an organization-owned plugin that is pinned. Uploading through the Plugins API, or a Git synchronization, stores the build and advances `latest_version_id`, while `served_version_id` stays put until someone chooses the new version. That interval is when you test.

To promote, set `served_version_id` to the build with `POST /v1/organizations/plugins/{plugin_id}`. Reverting uses the same call with an earlier version, and rolling forward uses it with a later one.

If the plugin is not pinned yet, your first such call pins it, and it cannot be unpinned afterward.